Batch API requests and prompt cache reads are both billed below Claude's base per-million-token prices. A Batch API request is 50% off. A prompt cache read is charged as a share of the base input price, and that share varies by model:

- 2.5% on Claude Fable 5.2 and Claude Fable 5.1
- 5% on Claude Opus 5.6, Claude Opus 5.5, Claude Sonnet 5.6 and Claude Sonnet 5.5
- 10% as the general rate